**A colleague's Claude API cost review quotes a cache multiplier, a savings percentage and a "recommended starting model", all without links. Where should those numbers come from?**

Two current Anthropic pages supply them. The Pricing page gives per-model rates and multipliers. The Cost Optimization page gives measured savings expectations and the starting-model recommendation. Ask your colleague to fetch both, note when they were fetched, and cite the page beside each figure. Rates or figures recalled from memory don't count as a source for any Claude model, and the per-model figures change with each model release. If the Cost Optimization page can't be fetched, describe expected savings in relative buckets with no numbers. A remembered number is a last resort and must be labeled "unverified - from memory" everywhere it appears.